An event marketer is assembling an invitation list for a dinner. She first asks Claude for healthcare companies in Boston, looks at what comes back, and then adds, "Only the larger ones." She wonders whether she needs to restate her whole request.

The prospect skill in the Common Room plugin, from the anthropics/knowledge-work-plugins repository, includes a Prospector usage guide that describes iterative refinement. It tells Claude to start with the user's initial criteria and to accept follow-up refinements as filter adjustments, "not a fresh search". Under that guidance, her industry and location criteria stay in place, and her second message adjusts the existing search by adding a size filter. She can keep refining in short follow-ups, each changing the filters on the search she began with.